Meir Amiel is President and Chief Trust and Infrastructure Officer at Salesforce, the company that connects businesses to their customers across sales, service, marketing, commerce, and more. His responsibility covers the trust and infrastructure foundations that Salesforce customers rely on every day: availability, security, governance, and compliance. On December 18, 2026, Anthropic published an interview with him in the Perspectives category of claude.com under the title "Salesforce's Meir Amiel on why safeguards belong in architecture."